# Three time formats in Grafana's HTTP API, compared

Time units are not uniform across Grafana's endpoints, as the endpoint reference of the grafana-api skill (grafana plugin, anthropics/claude-tag-plugins) warns. Depending on the call, a time is given in millisecond epoch, unix seconds or RFC-3339.

| Endpoint | Purpose | Time fields | Format |
|---|---|---|---|
| `GET /api/v1/rules/history` | Alert state-change history | `from`, `to` | unix seconds |
| `GET /api/annotations` | List annotations | `from`, `to` | millisecond epoch |
| `POST /api/annotations` | Create an annotation | `time`, optional `timeEnd` | milliseconds |
| `POST /api/alertmanager/{am}/api/v2/silences` | Create a silence | `startsAt`, `endsAt` | RFC-3339 |

The first two rows share parameter names but not units, so a `from` value written for one call does not carry over to the other.

The remaining inputs differ too. The history call also takes `ruleUID` and `labels_<name>`. Listing annotations accepts `type` (`annotation` or `alert`), `dashboardUID`, `panelId`, `limit`, and `tags`, which can be repeated and are combined with AND. That `limit` defaults to 100, and no `page` parameter exists. A new annotation also carries `tags`, `text`, `dashboardUID` and `panelId`, and becomes global when the dashboard is omitted. A silence body adds `matchers` (each with `name`, `value`, `isRegex` and `isEqual`), `createdBy` and `comment`; in its path, `{am}` is `grafana` or an external Alertmanager datasource UID. A single silence is fetched or expired at the singular `.../api/v2/silence/{id}`.

Identifiers vary as well. Newer endpoints take string UIDs and older ones numeric IDs. The reference prefers UIDs, and the `uid/` path for dashboards, folders and datasources, since UIDs survive dashboard export and import across instances and numeric IDs do not.